**Making plugin users pick from a fixed list in Claude Code**

A plugin author who wants a setting limited to a few known values, such as a reply tone of `neutral`, `warm`, or `formal`, lists those values in the `options` array of the setting's `userConfig` field in `plugin.json`:

```json
"tone": {
  "type": "string",
  "title": "Tone",
  "description": "Voice for generated replies",
  "options": ["neutral", "warm", "formal"],
  "default": "neutral"
}
```

Here `userConfig` is the manifest block of values that Claude Code asks the user to supply. Check which versions the plugin's users run first. On anything older than Claude Code v2.1.271, a single field with `options` keeps the whole plugin from loading.